The script is on disk, it's executable, and it runs when Mei calls it from a terminal. Yet Code sessions on the design team's Macs still refuse to open, ever since she edited by hand the setting that points to the script.

Mei's script is a corporate launcher, which Claude Desktop on 3P uses to start Claude Code for Code sessions. A working file isn't enough, because the value that names the launcher must also follow Claude Code's launcher value format. If it doesn't, Claude Desktop can't use the launcher and the session doesn't start. On a macOS or Linux device, that value sits in the device's Claude Code managed settings, either as `processWrapper` or as `CLAUDE_CODE_PROCESS_WRAPPER` in the `env` block. Mei should compare what she typed there against the launcher value format and correct it.